**Where does the beta header go for Claude file uploads in Java?** *A tutorial from a while back told me to send `files-api-2025-04-14` whenever I upload files. I'm starting a fresh Java service and can't figure out where to attach it.*

You don't attach it anywhere. That tutorial is out of date: the Claude Files API, which lets you upload a file and reference it from messages by ID, is out of beta. In the Claude Java SDK you reach it through `client.files()` and send no beta header at all.

Check your dependency version first, because this requires Java SDK 2.56.0 or later. If you also maintain older code that still sends `files-api-2025-04-14`, that code can be migrated off the header and onto `client.files()`.